Reviewing a key request for a film post-production studio, a teammate flags what looks like a missing permission. The tool fetches the studio's list of permitted network addresses for Claude Enterprise, adds the address of a temporary editing suite, and saves the result. The request names only `write:ip_allowlist`, with no read scope beside it.

The request is complete. On an Enterprise Admin API key, `write:ip_allowlist` allows both reading and replacing the organization's IP allowlist, so `read:ip_allowlist` isn't required alongside it. The IP allowlist endpoints are in beta.

The teammate's instinct is right everywhere else. `write:ip_allowlist` is the only write or delete scope that also covers reading. Others need their read scope selected too, for example `read:plugins` with `write:plugins`. For a tool that merely displays the allowlist, `read:ip_allowlist` is enough. The primary owner selects either scope.